The Claude for Legal Individual Contributor License Agreement v2.2 specifies, in section 7 (Third-Party Work), the label for work that is not the contributor's original creation. Such work is to be conspicuously marked "Submitted on behalf of a third-party: [named here]". The marking accompanies a submission that the contributor makes to Anthropic, PBC, which owns and manages the Claude for Legal project, separately from any Contribution of their own original work.